After acquiring two smaller labels, a music distributor has several Claude organizations under one Claude Enterprise tenant. An IT developer building an internal portal wants one page showing each organization, who belongs to it, and how it is configured, without asking every admin for screenshots.

The Compliance API supplies this directory data. It enumerates linked organizations, members, roles, and directory groups, and it reads each organization's effective settings, meaning the settings in force there.

A tenant has one parent organization, the top-level container that centralizes identity, with linked claude.ai and Claude Console organizations. For a key that covers the parent, the directory endpoints return data from every linked organization of either kind. Use a Compliance Access Key carrying the relevant scope in `x-api-key`, and send `anthropic-version` with an available version such as `2026-10-21`.